**Timeline: How Memory Reached Claude App Users in 2025**

**September 11, 2025: launch for teams.** Anthropic introduced memory in the Claude app, a feature with which Claude remembers the projects and preferences of a user and their team so that context does not have to be explained again. The rollout started that day for Team and Enterprise plan users. Anthropic said that memory introduces new safety considerations and that it had designed the feature to be useful in work settings while avoiding sensitive conversations and topics. It described a phased approach that began with teams at work, and said it would continue to evaluate and test memory before expanding availability.

**September 11, 2025: Incognito chat for everyone.** On the same day Anthropic introduced Incognito chats, which do not appear in conversation history and do not save to memory. Unlike memory, Incognito chat was available to all Claude users from the start.

**Before the October expansion: safety testing.** Anthropic ran what it called extensive safety testing on sensitive wellbeing-related topics and edge cases. The questions included whether memory could reinforce harmful patterns in conversations, lead to over-accommodation, or enable attempts to bypass safeguards. The testing identified areas where Claude's responses needed refinement, and Anthropic made targeted adjustments to how memory functions.

**October 23, 2025: Pro and Max plans.** Anthropic announced that memory was rolling out to Pro and Max plan users. Like Team and Enterprise users, they received project-scoped memory (a separate memory for each project), control to view and edit what Claude remembers, and Incognito chat. An editor's note on Anthropic's post "Bringing memory to Claude" says that its mentions of Max from before October 30, 2026 include what are now the Max and Ultra plans.